**Q: I have a Zoom Events event ID and a session ID, and I need the token for joining that session. Which scope does the call use?**

The endpoint is "Get ticket session join token by Event ID and Session ID", and its granular OAuth scope is `zoom_events:read:session_token` or, with the `:admin` suffix, `zoom_events:read:session_token:admin`. The partner-built Zoom plugin in Anthropic's knowledge-work-plugins repository lists it in its granular scopes reference under the Zoom Events Sessions group, despite the word "ticket" in the endpoint's name. It is a read scope, and it is distinct from `zoom_events:read:session`, which is listed for getting the session information.